A network team that turns on TLS inspection for a Claude Enterprise MCP tunnel can read tunnel tokens at the forward proxy, but it can't read the MCP requests or the MCP responses. Inside the inspected connection, those messages are wrapped in a second TLS session. One end of that inner session is Anthropic. The other end is the tunnel stack's own proxy, a component separate from the network's HTTP forward proxy, called `mcp-proxy`.